A shared chat snapshot in Claude contains every message sent before the moment of sharing, along with any artifacts from that part of the conversation. It does not keep up with the chat automatically. Messages sent after sharing remain private until the user opens the share dialog and clicks "Update shared chat," which brings those later messages into the shared version.